**Our people sometimes ask Claude about prescriptions, therapy, that kind of thing. I assume only diagnosed illnesses count as sensitive in smart reports?**

The category is wider than that. Health and medical is a restricted topic in smart reports, the Claude Enterprise feature that reports on how a team uses Claude, and it covers physical or mental health, pregnancy, medical leave, medication, therapy, and substance use. Both of your examples are on that list.

When Claude identifies a session as involving one of these subjects, the session is used only for aggregate analysis, and the report doesn't show a summary of it. You also can't ask custom questions on health and medical subjects, whether you write them yourself or customize a template question. Both guardrails stay on at all times.